The owner of a bakery has a draft flyer from Claude that is nearly right. The headline has the wrong wording, the spacing feels tight, and the photo sits too far left. He would rather fix these himself than describe the whole flyer again.

Claude Design, Anthropic's product for building visuals from a description, offers fine-grained control for this stage. He can edit the headline text directly. He can tune spacing and color with adjustment sliders, which Claude creates. For the photo, the layout controls let him drag, resize, and align elements directly, and they are intended for quick visual and aesthetic shifts. If he wants to flag one particular part of the flyer, he can comment on any element.